**Sending `self-hosted-files-2026-12-09` from cURL, the SDK, and `ant`**

`self-hosted-files-2026-12-09` is the beta that file requests to a self-hosted Claude Managed Agents server require, and each client sends it differently. cURL adds it to the `anthropic-beta` header. The `ant` CLI takes it with `--beta`, and its session commands need `--beta managed-agents-2026-04-01` too. The SDK takes it with each call instead of once on the client, and its session calls add the Managed Agents beta for you. In Python, with a client pointed at your server:

```python
betas = ["managed-agents-2026-04-01", "self-hosted-files-2026-12-09"]
files = client.beta.files.list(scope_id=session_id, betas=betas)
```